Prompts for a ferry operator's booking assistant are scattered across several files, next to the code that calls the Claude API. Its developer has been opening them one by one, guessing which lines were written for an earlier Claude model.

Claude Code can do this reading. It ships with the Claude API skill, which has a `prompt-audit` command. The developer starts Claude Code and runs it:

```text
$ claude
> /claude-api prompt-audit
```

The command reads both the project's prompts and its request code, then reports what was written for a different model. It proposes its edits as a diff, and it lists the parts that it deliberately left alone. The developer therefore reviews a patch to the ferry prompts, hunk by hunk, instead of a wholesale rewrite.